**Q: Once a custom connection is up, how do the other Claude for Manufacturing skills find out?**

They learn it from the plant profile, the plugin's saved record of the plant's setup. After a system is connected, the `custom-connector` skill has Claude record that system's `### Systems` line in the profile as `live (custom)`. The change is made through the `onboarding` skill's reconfigure. From then on, every skill that reads "CMMS connector live" (the maintenance system) or "CAD connector live" takes its live path.